**I copied the setup commands as written, but something named `mcp-tunnel` is already running. Safe to continue?**

*A teammate installed the Claude Enterprise MCP tunnel stack last quarter, and I need a separate one for my team.*

Stop before you run them. Reusing the name `mcp-tunnel` can replace the stack that your teammate has running. Leave that install alone and choose another name for yours, for example `mcp-tunnel-3`.

From then on, substitute your name wherever a step or command says `mcp-tunnel`. That holds during setup and for later work too. The substitution applies to the new install only, so commands aimed at the existing stack still use `mcp-tunnel`. The name goes on the release and namespace with Helm, the Application and namespace with Argo CD, and the deployment directory with Docker Compose.